**When the code-modernization plugin flags a business rule it extracted from my legacy code, and I make a call on it, does that decision actually carry through to later steps?**

Yes. The `modernize-review` command records a person's verdict on each flagged rule. Three later parts of the work read those recorded verdicts: the plan, the build and the tests. The 1.0.0 changelog of the code-modernization plugin for Claude Code describes this under the heading "People decide what only they can," meaning the call on a flagged rule belongs to a person, and the plugin's job is to record it and use it downstream.